A quarterly report with a bar chart can't be made citable in full through the Claude API's search results feature. The chart has no place there, since images and other media are unsupported, and an empty string is not a valid passage either. What fits is written text, sent as blocks whose `type` is `"text"` and whose `text` has at least some characters. Those blocks go in the `content` array of a `search_result` block.

```json
{"type": "text", "text": "Orders rose in the third quarter."}
```